`ANTHROPIC_API_KEY` holds the Enterprise Admin API key used to manage a Claude Tag Bundle's GitHub repositories through the Claude Tag API (beta, Claude Enterprise only). The key needs `read:claude_tag` to read the Bundle's lists and `write:claude_tag` to change them. On top of the general Claude Tag API prerequisites, two more items are required: the Bundle's ID, which starts with `capp_`, and, for every repository that you add, a connected GitHub organization in which Claude's GitHub App reaches that repository.